**Which activity type means an agent deployment was resumed?**

*I tried guessing `platform_agent_deployment_resumed` in the Compliance API. What's the real name?*

The value you want is `platform_agent_deployment_unpaused`. In the Compliance API activity feed (`GET /v1/compliance/activities`), resuming an agent deployment on the API platform is recorded under that name, as the counterpart of `platform_agent_deployment_paused`.

The other lifecycle values for deployments are `platform_agent_deployment_created`, `platform_agent_deployment_updated`, `platform_agent_deployment_archived` and `platform_agent_deployment_deleted`. One more, `platform_agent_deployment_run_triggered`, tells you that a deployment was run on demand. Pass any of these in the `activity_types[]` filter:

```
GET /v1/compliance/activities?activity_types[]=platform_agent_deployment_paused&activity_types[]=platform_agent_deployment_unpaused
```